**Finding the other tools that Anthropic provides**

A developer who knows code execution, web search and computer use has seen only part of what Anthropic offers for agents that use tools with the Messages API. More Anthropic-provided tools exist. When none of those three matches what the agent needs, the place to check for the rest is called Tool reference, which names every tool that Anthropic provides.